A computer science student building a campus-events MCP server with no login has two sets of rate limits ready, but he is unsure how a request gets sorted into one and what the server should send back when a caller runs out.

The tiered token-bucket pattern in the abuse-protection reference of the `build-mcp-app` skill, from Anthropic's `mcp-server-dev` plugin, spells out the steps. First, match `req.ip` against Anthropic's CIDRs (its IP ranges):

```ts
const ANTHROPIC_CIDRS = ["160.79.104.0/21", "153.61.216.0/21", "2607:6bc0::/48"];
```

Next, pick a bucket: `"anthropic"` for a match, which is a pool shared by claude.ai traffic, or `"ip:<addr>"` otherwise, which gives each address its own bucket. When the chosen bucket is exhausted, return HTTP 429 with a `Retry-After` header. Because the sorting depends on `req.ip`, he also needs `trust proxy` set to the exact number of trusted hops.